A portfolio review repeats the same drift, risk and concentration numbers in several places, and a number could end up paired with a differently worded standard each time. To keep a figure and its reference from drifting apart, one label is fixed by the drift analysis's Data Note and reused verbatim in the Step 2 tables, the Step 5 memo and the Step 6 Executive Summary. This rule, which requires every such figure to carry its governing reference, comes from the portfolio-rebalance-review skill in Anthropic's Claude for Financial Advisors plugin.